Whether Claude works with web pages through the Claude in Chrome extension or through the built-in browser of Claude Desktop on third-party (3P), addresses are looked up in one list that Anthropic maintains, the site safety list. The scope differs slightly: the extension checks website addresses, while the built-in browser checks public website addresses. This lookup is called the site safety check.